**The `model` value is replaced whole on a model update**

`model` on a Claude Managed Agents (beta) agent can hold more than an ID: it also accepts `effort`, `speed` and `inference_geo`. Updating to a new model replaces the entire value, and every omitted setting is reset. Retrieve the agent first to see what it has now, then resend the settings to keep. This Python update of a retrieved `agent` sends an effort level and a geo pin, while `speed`, being absent, is `"standard"`:

```python
client.beta.agents.update(
    agent.id,
    version=agent.version,
    model={"id": "claude-opus-5-6", "effort": "medium", "inference_geo": "us"},
)
```